**Q: My dispatcher is a dictionary keyed on tool `name`. I have a custom `screenshot` tool and I'm about to add the browser toolset. Will that hold up?**

Key it on the pair of `toolset_name` and `name`. On the Claude Messages API, a call to a member of `browser_toolset_20260801` or `computer_toolset_20260801` arrives as a `tool_use` block with the member in `name` and `browser` or `computer` in `toolset_name`. Both toolsets have a `screenshot` member, and your custom tool shares that name, so `name` alone is ambiguous.

Three more points for the handler:
- `input` holds the member's parameters and has no `action` field.
- Only results for member calls echo `toolset_name`.
- Several member calls in one turn form a batch action, which you run in order.